The first credential added for a service from the Claude's connectors tab in Claude Tag has broad reach by default. For a service such as Notion, it is on in every workspace and every channel as soon as it is saved. An admin who wants the connector to apply more narrowly should look at where a new connector applies before clicking Connect, because that click saves it.